**Showing one team only its own tunnels**

Hannah looks after tooling for a research group that shares an Anthropic organization with several other departments. Her existing script downloads every MCP tunnel in the organization and throws away the rows that belong to other teams.

The Admin API's List Tunnels endpoint, `GET /v1/organizations/tunnels`, can do the filtering. Its optional `workspace_id` query parameter accepts a Workspace ID, which starts with `wrkspc_`, and returns only the tunnels in that Workspace:

```bash
curl "https://api.anthropic.com/v1/organizations/tunnels?workspace_id=wrkspc_01AbCdEfGhJkLmNpQrStUvWx" \
    -H 'anthropic-version: 2026-10-21' \
    -H 'anthropic-beta: mcp-tunnels-2026-05-19' \
    -H "Authorization: Bearer $ANTHROPIC_API_KEY"
```

When `workspace_id` is omitted, the list covers all Workspaces, which is what Hannah had been receiving. The endpoint is deprecated and will be removed after a migration window, so her script works only until then; `/v1/tunnels` on the Claude API supersedes it.